Permission policies for Claude Managed Agents are offered on four platforms: the Claude API, Amazon Bedrock, Claude Platform on AWS and Claude Models on Google Cloud (Anthropic managed). Each platform has the feature in beta and supports it for all models. A policy decides whether a tool call is checked by the server (`auto`), waits for your approval (`always_ask`) or runs unchecked (`always_allow`). Amazon Bedrock has one noted difference: an agent toolset or MCP toolset that arrives without a policy receives `auto`, or `always_ask` where `auto` isn't available.